A product counsel at a software company is tired of reviews that treat every issue as an emergency. At her company, some issues are routine notes, some take real work, and a few stop a release. She wants findings sorted the way her own team sorts them.

The launch-review skill in the product-legal plugin, part of Anthropic's claude-for-legal GitHub repository, handles this in Step 4, "Calibrate severity." It tells Claude to check each finding against the company's risk calibration table in `~/.claude/plugins/config/claude-for-legal/product-legal/CLAUDE.md`. That table records what blocks at this company rather than generically.

The match decides the treatment. A finding matching a "usually FYI" pattern is noted and does not block. A "usually requires work" match gets the work specified, with a timeline estimated from the table. A "usually blocks" match is flagged prominently and routed according to the escalation table.